**Gmail connector: sending permissions and approval**

The Gmail connector lets Claude send, reply to, and forward emails, which is why Google's OAuth screen (the Google authorization page shown during authentication) mentions email sending permissions. Outside Auto mode, Claude by default asks for the user's explicit approval before each send, reply, or forward. On Team and Enterprise plans, owners decide whether members can allow these actions to run without asking each time.